**Pairing session: building a dashboard on Compliance API effective settings**

Two developers were adding the Claude Compliance API's effective organization settings endpoint, which returns one linked organization's enforced settings, to an internal reporting dashboard.

**Dana:** My join between settings responses and Activity Feed records matches nothing, and both sides have `organization_id`.

**Rui:** The name is shared but the format differs. In the settings response it is the bare UUID, the same value as `uuid` in the organizations list. On Activity Feed, chat, and project records it carries the `org_` prefix.

**Dana:** Second oddity. I called six linked organizations, and the dashboard counts six times as many keys as we have.

**Rui:** You are adding up `api_keys`, which sits at the top level beside `type`, `organization_id`, and `settings`. It lists every Compliance Access Key configured for the parent organization, so our parent-wide key gets the same array from each call. Count it once. A key for one organization behaves differently and lists only that organization's keys.

**Dana:** After deduplicating, the number is still higher than the keys in use.

**Rui:** Deactivated keys are kept in the array with `is_active: false`, which lets us review who had access earlier. Keys holding only the retired `read:compliance_org_settings` scope remain visible too, for audit and cleanup, even though that scope no longer grants access.

**Dana:** Last item is a history panel. Can I ask this endpoint for last month?

**Rui:** It takes no snapshots; you get the state at read time. Show current values from this endpoint, and fill the history panel from the Activity Feed, where changes to most of these settings surface as events. Note the word "most" in the panel's caption.